# Design note: advisor limits and advice handling in a research pipeline

**Context.** Our multistep research pipeline will run a lower-cost executor model that asks a stronger advisor model for guidance mid-task. The advisor is in beta on both the Messages API and Claude Managed Agents, and the two expose it differently.

**Requirement.** We want to set `max_uses` and `max_tokens` on the advisor, and we want to log the advice that it gives.

**Option A: Messages API.** Here the advisor is a tool. Each request includes an entry in `tools` with type `advisor_20260301` and the advisor model's name, sent under the beta header `advisor-tool-2026-03-01`. That tool accepts `max_uses`, `max_tokens` and caching options. Advice shows up in the response as `advisor_tool_result` blocks, which our logger would read.

**Option B: Claude Managed Agents.** Here the advisor belongs to the agent's configuration, and no tool definition is involved. The agent's `multiagent` block gets this setting, with the advisor model in place of the dots:

```
"advisor": {"type": "enabled", "model": ...}
```

The primary thread of a session can then consult that model partway through a turn. The setting has no `max_uses`, `max_tokens` or `caching` options. A logger would need to watch the session's event stream, since the advice arrives as thread events and not as `advisor_tool_result` blocks.

**Decision.** We chose the Messages API, because only its advisor tool accepts the two limits that we need. Either option would have satisfied the logging requirement, though with different code: response blocks in one case and stream events in the other.